**Example revision prompt for a chaining workflow**

In a two-step chaining workflow with the Claude API, the first request has Claude write an article and the second has Claude fix any constraints it missed. The revision prompt for that second request is sent with the article Claude just wrote and can read:

```
Revise the article provided below. Follow these steps to rewrite the article: 1. Identify any location where the text identifies the author as an AI and remove them 2. Find and remove all emojis 3. Locate any cringey writing and replace it with text that would be written by a technical writer
```

Each numbered instruction targets one kind of problem in the draft.